**Two organizations, one app design: what invoiced billing changes**

Whether Anthropic reviews a Linked billing app depends on how the owning organization pays. Linked billing, a Claude Platform OAuth feature in beta on the Claude API, lets customers link their organizations to an app that bills requests to them. Consider two companies with identical apps. Anthropic invoices Northfield for its API usage and doesn't invoice Harbor.

| Action | Harbor (not invoiced) | Northfield (invoiced) |
| --- | --- | --- |
| Publish the app | Reviewed | Not reviewed |
| Change the live app's name, logo, homepage, or redirect URIs | Reviewed | Not reviewed |
| Change the live app's permissions or client authentication | Not reviewed | Not reviewed |

Harbor's submission puts the app **In review** until Anthropic reaches a decision. On approval, the OAuth apps page in the Claude Console shows **Active**, the **Who can link** setting reads **Any Claude user**, and the **Test users** list is hidden. Connections made by those test users, the named people who could link before launch, survive the transition.

The second row has a cost for Harbor after launch. Touching any of those four items means that only test users can make new connections until Anthropic approves the edit, and the limit persists if Anthropic rejects it. Northfield makes the same edits with no review starting.

The third row is where the companies match. Either can adjust what the live app is permitted to do, or how its client authenticates, and no review follows.